**When one browser action in a turn fails**

Suppose a turn contains a `navigate`, then a `left_click`, plus a call to an unrelated custom tool. If the `navigate` is refused or fails, the click does not happen, while the custom tool runs anyway. This is how the Anthropic Python SDK's beta tool runner treats the browser toolset, `browser_toolset_20260801`: a turn's browser actions go in sequence up to the first failure or refusal, and tools outside the toolset are unaffected by that stop.